**Weird one. The Activity Feed says a Claude Tag credential got deleted and another got created, but all my colleague did was sign in again. Bug?**

Check the credential's type. If it's `mcp_oauth`, this is the expected record: when a sign-in replaces the secret of an `mcp_oauth` credential, the Activity Feed shows one credential created and another deleted.

Other replacements look different. A sign-in or automatic renewal for an `oauth2_authorization_code` credential records `ccr_agent_proxy_credential_rotated` with no Bundle ID and keeps the credential's `id`. A filter that looks only for rotation events will miss the `mcp_oauth` case. Changes are recorded only while the Compliance API is on for your organization, and the Claude Tag API is in beta for Claude Enterprise organizations only.